`com.anthropic.models.beta.bedrock.agents.BedrockAgentCreateParams` is the Java SDK's parameter type for creating an agent in Claude Managed Agents on Amazon Bedrock, which is in beta. It shows the fields of the create-agent request. C# keeps the same class name under its own namespace, as `Anthropic.Models.Beta.Bedrock.Agents.BedrockAgentCreateParams`. Go names the type differently, as `anthropic.BetaBedrockAgentNewParams`.